Async tools in Claude Managed Agents are not eligible for HIPAA. The feature, which is in beta, lets an agent keep working and respond to messages while its tool calls run. HIPAA ineligibility is not particular to async tools: it applies to all Managed Agents sub-features. The applicable endpoints are `/v1/agents`, `/v1/sessions`, and `/v1/environments`.